A ski resort operator charts how many security sign-off events its SIEM (security information and event management store) received each month. Its developer also needs to remember gaps without inflating that chart.

The daily Security posture check for the Claude Compliance API handles this with placeholders. The check compares attestation activities from the Activity Feed, as stored in your SIEM, with the current results of the Security posture endpoint. The two can disagree, because the feed can deliver an activity late and the endpoint keeps no history. A placeholder is a record that stands in for whatever one of the two lacks. Keep it apart from the stored activities, for example in its own table, so the chart counts only delivered events.

Both reads need a Compliance Access Key that covers the organization: `read:compliance_org_data` for the endpoint and `read:compliance_activities` for the feed, or `read:org_audit` for both.